A client paging through Compliance API results can be told that it has made too many requests. The correct reaction has two parts: hold the cursor (its position in the results) where it is, and delay the retry by a set number of seconds. That number comes from `retry-after`, and the status that calls for this handling is 429 Too Many Requests.